Claude for Word received an update that Anthropic announced in the Claude changelog on December 16, 2026. According to that entry, the add-in now lists its edits to a counterparty's markup as tracked changes in one place, so the user can accept or reject each one. The changelog tagged the update under the product Claude and the department Legal. Its headline read "Claude for Word now lists its redlines in one place."